**400 error with `server-side-fallback-2026-07-01` on Bedrock or Google Cloud**

*Ported our Claude refusal-retry code to Amazon Bedrock. Sending `server-side-fallback-2026-07-01`, getting 400. Bug?*

That response is expected. Amazon Bedrock returns a 400 error for the `server-side-fallback-2026-07-01` beta, and so does Claude Models on Google Cloud (Google managed).

If you were sending that beta in order to get fallback credit, meaning the token on a refusal that a retry on a fallback model redeems, you haven't lost the feature. Fallback credit is in beta on both platforms, and `server-side-fallback-2026-07-01` is just one of four betas that return the token fields. The feature's own beta is `fallback-credit-2026-07-01`, which returns the token fields and also supports the `usage.fallback_credit` outcome object.